About half the cost is the figure that recurs in Anthropic's measurements of a frontier Claude model delegating to cheaper workers, and each instance has a caveat. For work too large for any context window, the saving against the frontier model alone came with a lower score. For routine search, average cost fell by about half and the expensive tail fell further, yet the harder full set reversed the outcome. The gain needs bulk in the form of many independent pieces. This planning-and-delegating design is the orchestrator pattern.